**Is there a way to watch how much a Managed Agents session has used and cost while it's still going?**

Yes. Listen on the Claude Managed Agents (beta) session event stream, `GET /v1/sessions/{session_id}/events/stream`, for the session usage event, `BetaManagedAgentsSessionUsageEvent`. It is a periodic snapshot of the session's cumulative usage and its tracked list cost.

Because the figures are cumulative, each snapshot reports the running total for the session so far. Show the latest snapshot in your dashboard, and don't add snapshots together, since that would count the same usage more than once. The event arrives periodically, so the number that you display reflects the most recent snapshot.